When a question-answering prototype gives a poor reply, a machine learning lead wants to know whether to examine the lookup step or the pipeline as a whole. He would like to measure the two separately.

The Retrieval Augmented Generation (RAG) cookbook in Anthropic's claude-cookbooks repository is organized this way. Its evaluation runs on Promptfoo and is orchestrated by YAML config files, with the logic divided between two of them. `promptfooconfig_retrieval.yaml` evaluates the retrieval system in isolation. `promptfooconfig_end_to_end.yaml` evaluates end-to-end performance.

He chooses between them with the `-c` argument when running from the `evaluation` directory:

```
npx promptfoo@latest eval -c promptfooconfig_retrieval.yaml --output ../data/retrieval_results.json
npx promptfoo@latest eval -c promptfooconfig_end_to_end.yaml --output ../data/end_to_end_results.json
```

Each run writes to its own results file, so the retrieval results and the end-to-end results stay apart.